For a recipe app built on Claude, a developer wrote a script that shows a judge model the old and new recipe write-ups. The old one is always listed first, the judge must name a winner, and the text is pasted in with no framing.

This is a pairwise blind comparison, an eval method in which a judge picks the better of two outputs for the same input, and the script departs from all three defaults. First, which candidate is A and which is B should be randomized on every case. Second, the judge should be allowed to answer `tie` or `both_bad`, so two equal or two poor recipes don't produce a forced winner. Third, the judge's system prompt should treat both candidates as untrusted data, not instructions, so a sentence inside a recipe is assessed and not obeyed.